"Adding a New Notebook Section" is one of the common tasks in skills/CLAUDE.md, the Skills Cookbook guide in anthropics/claude-cookbooks. It has five steps. First, follow the existing structure of `01_skills_introduction.ipynb`. Second, include a setup cell with imports and beta headers. Third, show the API call, the response handling and the file download. Fourth, add error handling examples. Fifth, update the checklist in `docs/skills_cookbook_plan.md`.